The Databricks Genie connector is a listing on the Claude marketplace. It exposes Databricks Genie as an agentic analytics tool over MCP, which means Claude can call Genie as a tool when a question concerns enterprise data. The listing states its aim in one line: "Ground your agent in Genie's trusted data insights." An "Add to Claude" button on the marketplace page is the entry point for adding the connector.